Swapping the tools or MCP (Model Context Protocol) servers of one Claude Managed Agents session is possible without editing the agent it was created from. Wait for the session's status to be `idle`, then send replacements for `agent.mcp_servers` or `agent.tools`, which apply to that session alone. Plan credentials earlier, because vaults can be attached through `vault_ids` only at session creation. The method that performs the override is `sessions.update()`.